**True or false? Three claims about GitHub access in Claude Managed Agents (Java)**

These claims concern the beta Managed Agents classes of the Anthropic Java SDK, where a GitHub repository is mounted on a session as a session resource.

**"Each session can mount only one repository." False.** Several repositories may share a session, each at a `mountPath` of its own. One workable layout puts `https://github.com/org/frontend` at `/workspace/frontend` and `https://github.com/org/backend` at `/workspace/backend`.

**"In a list of repositories, the token is written on each entry." True.** Every element is a complete repository description with its own URL, mount path and token, wrapped in `SessionCreateParams.Resource.ofGitHubRepository(...)`:

```java
import java.util.List;

var resources = List.of(
    SessionCreateParams.Resource.ofGitHubRepository(BetaManagedAgentsGitHubRepositoryResourceParams.builder()
        .url("https://github.com/org/frontend")
        .mountPath("/workspace/frontend")
        .authorizationToken("ghp_your_github_token")
        .build()),
    SessionCreateParams.Resource.ofGitHubRepository(BetaManagedAgentsGitHubRepositoryResourceParams.builder()
        .url("https://github.com/org/backend")
        .mountPath("/workspace/backend")
        .authorizationToken("ghp_your_github_token")
        .build()));
```

Both entries here show the same placeholder, `ghp_your_github_token`, and each builder still makes its own `.authorizationToken(...)` call.

**"The vault's GitHub credential and the repository token are the same thing." False.** A vault is a credential store that a session attaches with `.addVaultId(vault.id())` on `SessionCreateParams.builder()`, and for GitHub it holds the MCP credential. The token for a mounted repository is a second credential, configured with `.authorizationToken(...)` on the repository resource as in the code above.